**Two separate retention paths for Agent SDK transcripts**

Local disk and external storage age out transcripts separately in the Claude Agent SDK. A fresh session leaves a file in the config directory and sends a copy to the `SessionStore` adapter, so both paths apply. After a run that was resumed from the store, no local file remains, which makes the store's own retention the sole policy governing that transcript. The local path, covering transcripts under `CLAUDE_CONFIG_DIR`, is controlled independently by the `cleanupPeriodDays` setting.